**What does "plan before coding" look like on a real task in Claude Code?**

*I get the theory, but I'd like a concrete case.*

Take building a document conversion tool. With the planning-first workflow in Claude Code, which moves from context to plan to implementation, you would make three requests in order. First, ask Claude to examine the existing tool examples and helper functions, so it has the relevant context. Next, ask it to plan out the implementation steps, telling it not to write code at this stage. Finally, request the actual code for the conversion tool. By the last request, Claude is working from the files it read and the plan it made.